**Q: I haven't connected Slack, email or my calendar to Claude. That means the internal-comms newsletter guide is useless to me, right?**

No, the guide plans for that case. The company newsletter guide in Anthropic's internal-comms skill (anthropics/skills repository) says that if Claude lacks access to the tools it lists, Claude can let the user know directly that responses would be better with access. If Claude has access to none of them, it can ask the user what they want to cover. The guide notes that the work changes in that situation: Claude will mostly be polishing what the user provides and fitting it to the newsletter format more directly.